Claude Opus 4.5 (`claude-opus-4-5-20251101`) responds to two controls when a Claude API request uses extended thinking, the deprecated fixed-budget setting. Effort shapes the whole response and works together with the thinking budget. `budget_tokens`, the budget itself, sets how deep the thinking goes. If changing effort on Claude Opus 4.5 leaves the thinking unchanged, adjust `budget_tokens`.